**Backlog triage: four feature tickets for a Claude app written in C#**

A product team sorts incoming tickets for an application built on the Anthropic C# SDK. For each ticket the tech lead records the Claude API endpoint and the types involved.

**Ticket 1: accept images and return citations.** Vision and citations both run on `client.Messages.*`, the non-beta endpoint. Search results, mid-conversation system messages, and request and response headers are in the same group, so later tickets about those need no beta path either.

**Ticket 2: adopt programmatic tool calling.** This feature is non-beta too. The estimate covers three types: the code execution tool `CodeExecutionTool20260120`, plus `ToolResultBlockParam` and `ContentBlockParam`.

**Ticket 3: reuse the Ticket 2 tool class for Agent Skills.** The lead sends this one back for a correction. Code execution tool classes carry dates, and Agent Skills are paired with `CodeExecutionTool20260521`, while `CodeExecutionTool20260120` is the pairing for programmatic tool calling. The endpoint stays `client.Messages.*` in both cases.

**Ticket 4: add web search for every customer.** Web search is non-beta, but the class depends on model and platform, so the ticket splits in two:

| Situation | Tool entry |
|---|---|
| Claude 4.6 and later models, Fable and Mythos included | `new ToolUnion(new WebSearchTool20260318())` |
| Older models, Vertex, or Foundry deployments hosted on Azure | `new ToolUnion(new WebSearchTool20250305())` |

The first row is the variant with dynamic filtering. Customers on Vertex or on Azure-hosted Foundry fall under the second row because of their platform.

All four tickets stay within the `Anthropic.Models.Messages` request types.